**Reference: deleting the credentials of a departing Helm MCP tunnel install**

The last step in removing one install of a Claude Enterprise MCP tunnel is deleting its credentials, so that a later install doesn't use the same certificate authority (CA) again. Work only on the departing install, with its own cluster context and name.

List the Secrets with `kubectl -n mcp-tunnel get secrets`. Look for `mcp-tunnel` and for each Secret you created for a token, CA or certificate.

| Contents | Secret |
| --- | --- |
| Connect token | `tunnel-connect` |
| Setup token | `tunnel-setup` |
| CA and server certificate stored by setup | `mcp-tunnel` |
| A CA of your own | `tunnel-ca` |
| A server certificate of your own | `tunnel-tls` |

Actual names can differ, because replacing a connect token or your own CA changes the name. Edit the first command below so it names every Secret found, then check what is left.

```bash
kubectl -n mcp-tunnel delete secret mcp-tunnel tunnel-connect
kubectl -n mcp-tunnel get pods,secrets
```

The listing should contain nothing from this install, except renewal pods that stay on Argo CD. A failed setup Job or its pods can linger, and this removes the Job with its objects:

```bash
kubectl delete job,sa,role,rolebinding,netpol -n mcp-tunnel \
  --field-selector metadata.name=mcp-tunnel-setup
```

On Argo CD, an object that persists needs its `argocd.argoproj.io/hook-finalizer` finalizer removed, which `kubectl edit` can do.

Backups of these credentials are deleted when no install uses the CA. If the departing install shared its connect token with another install, the work finishes by replacing the token on that other install.